**Q: Surely a customer who approved our app and set a generous spend cap can be charged for code execution too?**

Approval and spend caps don't change this one. Linked billing, the beta feature that lets a customer's Claude organization pay for requests your app sends, doesn't work together with billable code execution features. When a single request both bills a customer and uses those features, the Claude API refuses it with a 400.

The remedy is to send that request as one your own organization pays for, for example with `bill_to` set to `self`. Other Messages API (`/v1/messages`) requests for that customer can still be billed to them. If Anthropic has limited your organization to billing customers, paying yourself isn't available, and model requests that don't bill a user profile are refused with `linked_billing_required`.